`/to-spec`, `/to-tickets` and `/implement` are three skills in Matt Pocock's Skills, a Claude marketplace plugin, that deal with specs, tickets and building.

```
/to-spec
/to-tickets
/implement
```

Running `/to-spec` turns a conversation into a formal spec. With `/to-tickets`, plans are broken into trackable tickets. The `/implement` skill builds from specs and uses test-driven development (TDD) to do so.